The Squarespace plugin for Claude provides three tools for creating products in a Squarespace store, with a separate tool for each product type:

```
squarespace_create_physical_product
squarespace_create_service_product
squarespace_create_gift_card_product
```

The first is named for physical products, the second for service products and the third for gift card products. All three appear in the tool list on the plugin's page in the Claude marketplace.